If your access token comes from `gcloud auth application-default print-access-token`, you can read a single Managed Agents thread by placing that token in the `Authorization` header and putting your project and workspace IDs in the URL path, along with the version and beta headers:

```bash
curl https://claude.googleapis.com/v1/projects/$ANTHROPIC_GOOGLE_CLOUD_PROJECT/locations/global/workspaces/$ANTHROPIC_GOOGLE_CLOUD_WORKSPACE_ID/invoke/v1/sessions/$SESSION_ID/threads/$THREAD_ID \
    -H 'anthropic-version: 2026-10-21' \
    -H 'anthropic-beta: managed-agents-2026-04-01' \
    -H "Authorization: Bearer $(gcloud auth application-default print-access-token)"
```

That command is the beta Get Session Thread request for Google Cloud (Anthropic managed).